**New vendor on this AI project. What does aia-generation do about it?**

It raises a handoff flag. The aia-generation skill, the AI impact assessment workflow in the ai-governance-legal plugin of Anthropic's claude-for-legal repository, tells Claude that when a new vendor is involved it should point to the plugin's vendor AI review skill. The flag is conditional: if no AI addendum has been reviewed for that vendor, the review should be run before production. The command is:

```
/ai-governance-legal:vendor-ai-review
```

Both conditions matter, namely a new vendor and no reviewed AI addendum for it.